Marisa keeps the books for a logistics company on a Claude Enterprise plan. Every month she emails the IT lead asking for invoices and a screenshot of current spend limits, because she can't open those screens herself and nobody wants to make her an Owner.

A custom role with the Billing admin permission solves this. Admin permissions open specific administrative areas to members whose role is set to "Custom." Billing, at either View or Manage, opens two pages in organization settings. The Billing page shows the plan, seats, addresses, and invoices. The Usage page shows spend limits, credits, and extra usage.

Since Marisa only reads these figures, the IT lead sets Billing to "Can view" on the Permissions tab of the role editor, assigns the role to her group, and sets her role to "Custom."